**When `tasks/list` is unsafe**

If an MCP server cannot tie its tasks to the party entitled to them, nothing but the task ID keeps one client from cancelling or reading another's task. Supporting `tasks/list` in that situation is unsafe in any form. The binding that is missing here is the authorization context, whose implementation is left to individual servers and their bespoke permission models. The Model Context Protocol proposal SEP-2663, created on 2026-04-27, raises this point and notes that such binding is often impossible.